Renew, sign in again, compare folders: those three moves, in that order, address a Claude API 401 in Ruby code that uses an `ant` CLI sign-in with the `anthropic` gem through at least 2.22.0. Each later move depends on the earlier one not solving the problem.

```bash
ant models list   # renews the sign-in
ant auth login    # if the renewal command fails
```

When requests are still rejected with 401, the CLI and the gem may not be looking in the same folder, and the variable to examine is `XDG_CONFIG_HOME`.